A support team lead, Marcus, asks Claude to draft replies from a customer ticket plus an excerpt of the refund policy. He separates the two with a few blank lines, and the drafts vary from run to run: some seem to read the policy text as something the customer wrote.

XML tags fit this job. Inside a prompt they act as delimiters, markers that show where one piece of content begins and ends. They help Claude understand how the prompt is structured and what its author intends, which leads to more consistent and accurate responses. Marcus replaces the blank lines with a named pair of tags around each item and leaves his instruction outside them:

```
Draft a reply to the ticket that follows the policy.

<customer_ticket>
{customer_ticket}
</customer_ticket>

<refund_policy>
{refund_policy}
</refund_policy>
```